**When the prompt string goes missing in a Claude Code telemetry backend**

Some backends turn dotted attribute names into nested objects. On Claude Code's `claude_code.user_prompt` OpenTelemetry event, they interpret `prompt.id` as a field `id` within an object called `prompt`, and the string value of the `prompt` attribute can be lost. Claude Code v2.1.287 and later send an identical copy of the value under another name for these backends. The copy stays redacted unless `OTEL_LOG_USER_PROMPTS=1` is set, exactly like the original. Read it from `prompt_text`.